**Counting brand mentions and citations in AI answers**

To measure how a brand shows up in AI answers, a team can declare a set of AI-answer observations and count the distinct mentions and citations of the brand inside it. Automations.app offers a skill for this that keeps four things transparent: the denominators, the aliases, the deduplication and the missing data. It is part of the AI Search & SERP plugin on the Claude marketplace and is named `ai-brand-citation-visibility`.